**The shape and voice of a Clinical Trial Forecast report**

Clinical Trial Forecast is a skill in Anthropic's anthropics/life-sciences GitHub repository. It estimates the probability that a registered clinical trial meets its goal and returns a cited report with the simulation model behind the number. The writing of that report is governed by one file, `prompts/STYLE_GUIDE.md`. The guide is loaded ahead of the task instructions in every report-writing prompt: the narrative, the appendix, the summary, condensing, copy-editing and the claim-ledger edits. Where it conflicts with anything else in a prompt, the guide wins. Its opening instruction to Claude is to write "like a careful human analyst explaining the case to a colleague, not like a machine emitting compressed facts."

The colleague is whichever audience the request names, and the default is drug-development decision makers and clinical-development specialists. Such readers get context rather than a primer, so the report does not explain an estimand or non-responder imputation. Abbreviations are defined once where they first appear, and there is no glossary. Only standard terms of art are allowed, which rules out coinages such as "decision trial" or "go bar".

The order of parts is fixed. A short Summary comes first, then a single narrative, then an appendix, and after those only the model's parameter table and a short Methods note. The whole runs to about 6–9k words including tables. Separate analytical chapters, a separate analysis essay and a methods primer are all excluded.

Narrative and appendix divide the labour. The narrative walks through the simulation model's stages and shows the data and the modelling choice behind each adjustment. It is a prose argument that tables and figures support, never a table of numbers joined by fragments. The exact mathematics, parameters, scenarios and validation belong in the appendix.